**Adding system context without replacing the system prompt**

To give sessions extra privileged instructions while leaving the top-level system prompt in place, a Managed Agents deployment (beta, Claude API) can append a `role: "system"` turn that covers the current turn and every one after it. The event for this is `system.message` in the `initial_events` of `POST /v1/deployments`. Its content is limited to text, and it works only on models that accept mid-conversation system messages. Placement is strict: no more than one per request, in last position, directly following the `user.message`, `user.tool_result` or `user.custom_tool_result` that it goes with.